**Capping an autonomous Agent SDK debugging run**

An autonomous debugging agent needs a cap against runaway sessions and enough reasoning for a hard bug. In the Claude Agent SDK, the cap on passes through the loop is `maxTurns: 30` in TypeScript (`max_turns=30` in Python), and thorough reasoning comes from `effort: "high"`. Running out of turns yields subtype `error_max_turns`, after which the saved session ID allows resuming with a larger limit. A single-shot `query()` throws after that result, hence the try block.

```typescript
import { query } from "@anthropic-ai/claude-agent-sdk";

try {
  for await (const message of query({
    prompt: "Find and fix the bug causing test failures in the auth module",
    options: { maxTurns: 30, effort: "high" }
  })) {
    if (message.type === "result" && message.subtype === "error_max_turns") {
      console.log(`Hit turn limit. Resume session ${message.session_id} to continue.`);
    }
  }
} catch (error) {
  console.log(`Session ended with an error: ${error}`);
}
```